**Q: I can already run and score one test case against Claude. How do I do it for my entire dataset?**

Wrap the single-case function in a loop. The Claude Academy course "Building with the Claude API" does this in Python with `run_eval(dataset)`, the function that coordinates the whole evaluation:

```python
def run_eval(dataset):
    results = []
    for test_case in dataset:
        result = run_test_case(test_case)
        results.append(result)
    return results
```

Here `run_test_case` is the course function that sends one test case to Claude and grades the response. `run_eval` calls it on every test case in the dataset, appends each result as it arrives, and returns them all in a single list with one entry per test case.